**Q: I'm a new IP paralegal trying out ip-legal. What records does it keep for us, and are my setup answers permanent?**

The orientation that Claude gives during the cold-start interview (setup) of the claude-for-legal ip-legal plugin lists three things the plugin maintains. One is a practice profile with the brand watch list, approval chain and C&D (cease-and-desist) triggers. Another is a portfolio register with renewal deadlines. The third is per-matter clearance and triage memos. The plugin learns your practice-area mix, jurisdiction footprint, enforcement posture and approvers, and writes them into a plain-text file that every skill in the plugin reads. Your answers are not permanent: the orientation says, "Everything you answer can be changed later."